Sofia, an agency account director, spent an afternoon with Claude assembling a list of retail marketing heads. She goes on leave tomorrow, and two colleagues need to keep working from the same list while she is away.

She built the list with the Lusha plugin for Claude, which finds and enriches business-to-business contacts and companies, so she can use its workspace tables. The plugin can save results to a Lusha table that the user's team can reopen. Lusha's Claude marketplace listing states it in one line: "Save results to a Lusha table your team can reopen."

Sofia asks Claude to save the results to a table in her Lusha workspace. Her colleagues can then reopen that table and continue from her results without repeating the search.